**Questions and answers about Sumeet Doshi and the HaemoLink app**

**Who built HaemoLink, and with what help?**
Sumeet Doshi built it completely solo. The description of his Code with Claude session named Claude as his build partner.

**What kind of product is it?**
HaemoLink is a mobile app. Doshi made it in response to a crisis he had seen, in which doctors are unable to find blood.

**How did Code with Claude describe the urgency?**
The session listing measured the risk in minutes. Its wording was: "Every minute a doctor can't find blood a life is at risk."

**What story was Doshi expected to tell?**
His session was billed as an account of the path from seeing this crisis to shipping HaemoLink. The listing used the future tense, saying "Sumeet will share how he went from seeing this crisis to shipping HaemoLink."

**How far along was the app when the session was listed?**
It was in active pilot with doctors, according to the Code with Claude description, which also called it "a real mobile app."

**Did Doshi appear in a group session?**
Yes, the agenda named him as one of four people in "Same model, three different worlds: Japan, India, Australia" on the Builder stage. He was listed with Yuta Hayashi (Determinant, Inc.), Rye Smith (Spruik Co.) and Anthropic's Jason Bigman.